To print the method, URL and status code of requests sent by the Anthropic Python SDK, write a function that reads `request.method` and `request.url`, forwards the request with `call_next(request)`, reads `response.status_code`, and returns `response`. Put it in the list given to `Anthropic(middleware=[...])`. A function registered this way is SDK middleware, typed with `APIRequest`, `CallNext` and `APIResponse[Any]`.

```python
from typing import Any

from anthropic import Anthropic, APIRequest, APIResponse, CallNext


def logging_middleware(request: APIRequest, call_next: CallNext) -> APIResponse[Any]:
    response = call_next(request)
    print(request.method, request.url, response.status_code)
    return response


client = Anthropic(middleware=[logging_middleware])
```